Weekdays at 07:32, New York time, is when the daily-brief agent from the anthropics/claude-quickstarts repository starts writing its morning brief. The agent is a Claude Managed Agents scheduled deployment, so that timing is declared in the frontmatter of its deployment file, `agents/daily-brief/deployment.md`. The time and days are written as the cron expression `"32 7 * * 1-5"` and the zone as `America/New_York`, both under the `schedule` key with `type: cron`:

```yaml
schedule:
  type: cron
  expression: "32 7 * * 1-5"
  timezone: America/New_York
```